**Building an allowlist from past transcripts**

To cut down on repeated approval requests, a Claude Code user could have an allowlist drafted from actual usage starting with version 2.1.111 (April 16, 2026). The draft was ranked by priority, targeted the `.claude/settings.json` file, and was based on the read-only Bash and MCP (Model Context Protocol) tool calls that showed up commonly in transcripts. The skill that produced this suggestion was invoked as `/less-permission-prompts`.